An operations lead at a catering company is tired of AI output that arrives as loose text. She needs a budget spreadsheet whose totals are calculated by formulas and a slide deck she can send to the owner without rebuilding it.

Anthropic's Claude Cowork product guide lists "real deliverables" among the key capabilities of Claude Cowork. It produces Excel files with working formulas, PowerPoint decks, and formatted documents that can be handed off without reformatting. Her budget would therefore come as an Excel file with working formulas, and her presentation as a PowerPoint deck.

If either needs more work, spreadsheets and slides can be opened and refined further in Claude for Excel and Claude for PowerPoint. She would take the budget to the first and the deck to the second.